Can a dashboard that must show every session transition be built on Claude Managed Agents (beta) webhooks alone? It can't, because a notification disappears silently when its last delivery attempt fails. There is no queue that holds it for later and no signal reporting the loss. The fix is reconciliation: list or fetch the resources through the API instead of treating webhooks as a durable log. With the Python SDK, fetching one session looks like this, where `session_id` is a `sesn_...` value you stored earlier:

```python
session = client.beta.sessions.retrieve(session_id)
```